On Claude models that run the preserved-thinking check, a client-side edit of earlier turns invalidates later thinking, in addition to breaking the prompt cache from the edited point. A cost plan for the Claude API therefore needs an extra reference whenever it includes a lever that edits history, `system` or `tools`. A single such lever is enough to make Anthropic's Preserved thinking page required for that plan.